**Why an allowed `rm` on a drive still asks**

Having allowed `rm` with a rule such as `Bash(rm *)`, you might expect `rm -rf /Volumes/USB/build` to run straight away in Claude Code. It gets asked about or denied instead, with your permission mode deciding which, because Claude Code gives it the treatment reserved for critical-path removals: `rm` or `rmdir` commands on directories it protects. This behavior, found on macOS, Linux and WSL, is the mounted drive prompt. Approving it lets the deletion proceed. To disable it, set `CLAUDE_CODE_DISABLE_MOUNTED_DRIVE_RM_PROMPT` to `1` in your shell and launch Claude Code from that shell.